**`claude plugin eval init` and the working directory**

`claude plugin eval init` scaffolds a Claude Code plugin's eval suite under the current working directory. Run from somewhere that isn't a plugin's root, such as a home directory or a repository root whose plugin lives in a subdirectory, it stops with `<directory> is not a plugin or skill folder`. Stopping avoids creating an `evals/` directory the plugin would never see. Change to the directory that holds `.claude-plugin/plugin.json` or the skill's `SKILL.md` and retry. Passing `--eval-dir` scaffolds the suite elsewhere on purpose.